Supported models for Claude Managed Agents (beta), Anthropic's offering for autonomous agents, number twenty. The full set of IDs:

`claude-fable-5-2`, `claude-mythos-5-2`, `claude-fable-5-1`, `claude-mythos-5-1`, `claude-fable-5`, `claude-mythos-5`, `claude-mythos-preview`, `claude-opus-5-6`, `claude-opus-5-5`, `claude-opus-5`, `claude-sonnet-5-6`, `claude-sonnet-5-5`, `claude-sonnet-5`, `claude-haiku-5-5`, `claude-haiku-4-5-20251001`, `claude-opus-4-8`, `claude-opus-4-7`, `claude-opus-4-6`, `claude-sonnet-4-6`, `claude-opus-4-5-20251101`.

Two of these IDs end in a date suffix: `claude-haiku-4-5-20251001` and `claude-opus-4-5-20251101`. The model is one part of an agent's definition, alongside its system prompt, tools, MCP servers and skills.